**Tool execution errors, protocol errors, and the MCP client**

Tool execution errors, which a Model Context Protocol (MCP) server reports in a tool result with `isError: true`, SHOULD be provided by the client to the language model to enable self-correction. Protocol errors, which arrive as standard JSON-RPC errors, get a weaker rule in specification version 2026-07-28: the client MAY provide them to the model, though they are less likely to result in successful recovery.